**We have timings for a change and already marked it dropped, though it never went through the eval. Tagging its diff "measured" seems fair, since we did measure it.**

Timings alone don't earn that tag. In a measured latency search on a Claude API workload, each change has a status in the options table, and its diff carries a tag that follows from the status. For kept, dropped and can't tell alike, the tag is "measured" once the change has met the eval and "quality not checked" until then.

Your dropped change is therefore "quality not checked" for now. The search gives such changes a later chance: in the passes that remove each kept change once, every change that hasn't yet met the eval is added once.